**I fixed a typo in one tool's description between turns and now Claude Opus 5.6 gives me a 400. I thought the worst case was a cache miss?**

The cache miss is only half of it. On the Claude API, editing a tool's entry in `tools[]` mid-conversation restarts the prompt cache and also invalidates the thinking blocks from earlier turns. Sending those blocks back returns a 400 on every account on Claude Opus 5.6, Claude Sonnet 5.6, Claude Fable 5.2 and Claude Mythos 5.2. Other models that run the same check may reject them too.

Leave `tools[]` as first sent. To change the text mid-conversation, use the beta header `inline-tools-2026-09-15` and send a `tool_addition` block carrying a `tool_definition`. Without that beta, save the fix for a new conversation.